Gareth owns a small business in Leeds and has no lawyer to call. Setting up a privacy tool, he says he handles everything himself and wonders where he would even find someone qualified.

For users without regular attorney access, the `cold-start-interview` skill of the privacy-legal plugin, in Anthropic's claude-for-legal GitHub repository, names the professional regulator's referral service as the fastest starting point for finding a licensed legal professional. That means the state bar in the US, the SRA or Bar Standards Board in England & Wales, the Law Society in Scotland, Northern Ireland, Ireland, Canada or Australia, or the local equivalent. The skill says many offer free or low-cost initial consultations.

Gareth would start with the SRA or Bar Standards Board. The skill also says local law school clinics and SCORE mentors can point small businesses in the right direction, and that legal aid organizations cover many practice areas for individuals.